Schwab's "percent of account" figure is a fraction from 0 to 1. It measures a position's share of the account's long securities market value, not of the account's total value. The Schwab read rules in Anthropic's Claude for Financial Advisors plugin tell Claude to carry the figure as given and never convert it. Claude puts two values beside it: the position's market value and the account's long securities market value. As an example, `0.2479` means 24.79% of the securities held long.